Six connectors are named by Anthropic as already available in Claude before the advisor-focused ones arrived: Microsoft 365, Salesforce, DocuSign, Box, S&P Global and Morningstar, with more beyond those. A connector lets Claude access an outside system or provider. The newer connectors for custodians, portfolio platforms, CRMs and planning tools were added alongside these as part of Claude for Financial Advisors.